When a Model Context Protocol (MCP) client needs to learn which prompt templates a server offers, it uses a paginated, cacheable JSON-RPC 2.0 method. Pages are requested by passing an optional `cursor` value in the request parameters. The method is `prompts/list`, shown here without the `_meta` fields that specification version 2026-07-28 requires on every real request:

```json
{"jsonrpc": "2.0", "id": 1, "method": "prompts/list", "params": {"cursor": "optional-cursor-value"}}
```